Managing agents as code, meaning describing them in files kept in a repository, became possible through Anthropic's ant CLI in version 1.30.0. A changelog entry that Anthropic dated September 3, 2026 introduced the capability. The release that brought it added one named command for this job, and that command is `ant apply`:

```
ant apply
```